**Q: I'm a product manager, not an engineer. Would our customers notice anything if we connected Claude to remote MCP servers, or is this purely a developer thing?**

Both groups benefit. Remote MCP servers expand the capabilities available to developers and to end users, because they make various services and tools available remotely through the MCP protocol. Your engineers connect a server with the Anthropic MCP connector API, and the services and tools on that server widen what your Claude-based product can offer the people who use it.

What you gain depends on the particular server, so start with its documentation. These servers are deployed by other companies, so have your team review the security practices and terms of each one and connect only to those you trust.